**Q: We make a product and just found a competitor's patent that worries us. I want to chart our product against their claims. Which claude-for-legal skill handles that?**

That situation goes to `ip-legal:fto-triage`. The `/claim-chart` skill in Anthropic's claude-for-legal `litigation-legal` plugin notes that FTO triage uses the same mechanics as a claim chart, but from the potentially-accused posture, meaning the side whose product might be accused of infringing. When the job is evaluating your own product against a third-party patent, the skill instructs Claude to route the work to FTO triage and to use the claim-chart skill's format. So the routing changes to `ip-legal:fto-triage`, while the layout stays that of a claim chart: claims broken into elements, with each cell pin-cited.